**`${CLAUDE_PLUGIN_ROOT}` and `${CLAUDE_PLUGIN_DATA}` in Claude Code**

`${CLAUDE_PLUGIN_ROOT}` and `${CLAUDE_PLUGIN_DATA}` are skill variables that Claude Code substitutes only in plugin skills. The first is the plugin's installation directory, used to reference scripts or files bundled anywhere in the plugin, including resources shared between the plugin's skills. The second is the plugin's persistent data directory, which survives plugin updates. It suits installed dependencies, generated files, and caches that must outlive an update.